Per million tokens, Claude Sonnet 5.5 lists at $2 USD for input and $10 USD for output. Prompt caching adds three more rates: $2.50 USD to write to the 5-minute cache, $4 USD to write to the 1-hour cache, and $0.10 USD to read from the cache. A 1-hour write therefore costs twice the input rate on Claude Sonnet 5.5. The read price is specific to this model; Claude Sonnet 5's cache-read price, for comparison, is $0.20 USD per million tokens.